Each call that Claude makes in a `tool_use` turn needs its own answer, including calls that the application declined to run. A manual Python loop for the Claude API gathers those answers in one list, flags the declined ones with `"is_error": True`, and sends the whole list as one user message placed right after the assistant's `response.content`. Every item names its call through `tool_use_id` and has the type `tool_result`.

```python
# ok_block and bad_block are tool_use blocks; output is the tool's return value
tool_results = [
    {"type": "tool_result", "tool_use_id": ok_block.id, "content": output},
    {"type": "tool_result", "tool_use_id": bad_block.id, "is_error": True,
     "content": "path escapes the project root"},
]
messages.append({"role": "assistant", "content": response.content})
messages.append({"role": "user", "content": tool_results})
```